The Sprinto plugin, listed in the Claude marketplace, helps authorized organization users search and manage evidence, according to its description. Its evidence tools include:

```
action__ADD_MANUAL_EVIDENCE
action__ADD_MONITOR_CUSTOM_EVIDENCE
action__ARCHIVE_ORG_EVIDENCE_REQUEST
```

Two of these are ADD actions, named for manual evidence and for custom monitor evidence. The third is an ARCHIVE action whose name refers to an organization evidence request.